**Q: As I understand it, Rakuten thinks work design matters more than model intelligence as the limiting factor. Correct?**

Yes, that matches Rakuten's position as stated in the description of its Code with Claude session on driving "AI-nization" across the company. Among the session's topics is "why the ceiling is set by how work is structured rather than by model intelligence." In Rakuten's view, then, the upper limit comes from the way work is organized, and the intelligence of the model is not what sets it. This is Rakuten's own claim. The company still pays attention to models: the same description lists how Rakuten evaluates models to maximize business value as another topic of the session.